**Worked example: `/imessage:configure` on a Mac set to `pairing`**

Suppose a user of the iMessage plugin for Claude Code (`imessage@claude-plugins-official`) has Full Disk Access granted and a direct-message (DM) policy of `pairing`. They invoke the skill:

```
/imessage:configure
```

Anything typed after the command would be ignored, since this user-invocable skill only shows status. Its allowed tools, `Read` and `Bash(ls *)`, cover reading `~/.claude/channels/imessage/access.json` and listing the Messages database.

The skill directs Claude to report the DM policy with a one-line explanation, followed by the number of allowed senders and their handles (phone numbers or emails). Because the policy in this case is `pairing`, the report also includes the count of pending pairings and their codes, an item shown under no other policy. A concrete next step based on the current state closes the report.

Here the skill also requires an unprompted warning, to be given immediately. Its wording is: "Your policy is `pairing`, which auto-replies a code to every contact who texts this Mac. Switch back to `allowlist`?" Claude is told to offer this command with it:

```
/imessage:access policy allowlist
```

The skill's case for an allowlist is that the plugin works on the user's personal `chat.db`. The user already knows the phone numbers and emails of the people they would allow, so pairing has no ID-capture problem to solve and only adds unsolicited auto-replies.

If the user switches, the new policy takes effect immediately. `access.json` is re-read on every inbound message, so nothing has to be restarted.